The web search tool joined the Claude API on May 7, 2025. Anthropic launched it so that Claude could access up-to-date information from the web. It is distinct from the web fetch tool, which launched later, in beta on September 10, 2025, and which retrieves full content from specified webpages and PDF documents.